**`memory_versions.redact` accepts historical versions only**

`memory_versions.redact` scrubs the content of one past version in a Claude Managed Agents memory store (beta). A version is the immutable snapshot recorded each time a memory changes. The newest version of a memory that still exists is its current head, and redact cannot act on it. Make the leaked text historical first, by updating or deleting the memory, and then redact the superseded version. In Python:

```python
client.beta.memory_stores.memories.update(
    mem.id,
    memory_store_id=store.id,
    content="Always use tabs, not spaces.",
)
client.beta.memory_stores.memory_versions.redact(
    version_id,
    memory_store_id=store.id,
)
```

Here `version_id` identifies the older version that held the secret.